Suppose a mod, meaning plugin code in Claude Code, sends a prompt because the user pressed something, typed a command or gave an answer. Since version 2.1.333 that prompt counts as a user-started turn, through `consent` on `$.prompt.submit` and `next.origin.isByPerson`. If the prompt shouldn't wait until the current turn finishes, the same release lets it join that turn at the next step by passing this option to `$.prompt.submit`:

```
wait: false
```